**Q: Where does the `org:admin` token for the Claude API's federation endpoints come from?**

There are two ways to get it. The first is to log in from the command line and request the scope:

```
ant auth login --scope org:admin
```

The second is a workload identity federation (WIF) rule. Whichever route you take, the Claude API's federation issuer endpoints (`/v1/organizations/federation_issuers`) and federation rule endpoints (`/v1/organizations/federation_rules`) require an OAuth access token with the `org:admin` scope. An Admin API key is not a substitute, because these beta endpoints don't accept one. Anthropic's guide on the topic is titled "Manage WIF with the Admin API".